**I stream Claude's output in Ruby and inspect each block when it ends. What do I get back if a block was cut off before it finished?**

You get an `incomplete_*` block. Anthropic Ruby SDK 2.25.0, released on 2026-12-22, made streaming handle incomplete blocks and replayed output. For a block that was cut off, `ContentBlockStopEvent#content_block` holds an `incomplete_*` block, so code that reads `content_block` on that event should allow for those block types as well as the finished ones.

The release also updated the SDK's RBI and RBS types, its type definitions for Ruby type checking, to include the `incomplete_*` blocks. If you rely on those definitions, the new blocks appear in them from 2.25.0.